**Can a hook see the model and context window? I also spotted some unfamiliar keys on the `Settings` type around 0.3.345.**

Claude Agent SDK for TypeScript 0.3.345 added two fields to the hook input type `BaseHookInput`: `model` and `context_window`. Both are optional, so a hook should cope with either one being missing.

That release also added two keys to the `Settings` type. One is `permissions.webFetchAllowRulesSkipAsk`, under `permissions`, and the other is `sandbox.allowManagedExcludedCommandsOnly`, under `sandbox`. If TypeScript doesn't recognize any of these four names in your project, check that the installed SDK is 0.3.345 or newer.